OpusClip is a plugin in the Claude marketplace, listed at claude.com/marketplace/plugins/opusclip. The listing's tagline reads "Turn long videos into viral short clips." According to that listing, OpusClip takes long videos and turns them into short clips that are ready to post, and the work happens inside Claude. The page also carries an "Add to Claude" link.